A plugin that an administrator requires, or installs for every user, may include a local MCP (Model Context Protocol) server. Beginning with Claude Desktop v20.24353.0 (2027-01-05), such servers started in Code sessions even with `isLocalDevMcpEnabled` at `false`; the exception is a configuration in which `allowedPluginMcpServers` is set. Claude in Chrome was also freed from this setting in organizations that have the Enterprise Admin Console, where a `false` value for `isLocalDevMcpEnabled` ceased to stop it.